A review memo written against v3 of a contract is out of date the moment opposing counsel sends v4. A deal team using Claude Cowork can instead work from a single link to the clause table, brought up to date by running the review skill again or by scheduling it to refresh. Claude can also be asked to keep a short "what changed since last turn" note at the top. The user gets this by asking Claude to publish the clause table as an artifact.